Some requests to a chess-coaching app are trivial ("what does castling mean?") and others need deep analysis. The developer has written a small classifier that guesses how many tokens of reasoning each question deserves, and plans to pass that number to Claude Opus 5.

Claude Opus 5 uses adaptive thinking, in which the model decides for itself how much to think. The control available to the developer is the effort parameter, which steers that decision. On the Claude API, the default effort for Claude Opus 5 is `high`, so requests that leave it unset run at `high`.

The classifier's approach resembles extended thinking, the manual `budget_tokens` mode on earlier models. With Claude Opus 5, the developer leaves the amount of thinking to the model and steers it through effort.